Endpoint URL validation is the request Zoom sends, as the `endpoint.url_validation` event, when a Team Chat chatbot's Bot Endpoint URL is configured or changed in Zoom Marketplace. According to the Zoom plugin's Team Chat webhook guide (anthropics/knowledge-work-plugins), this validation fails when the endpoint's response format is incorrect. The solution the guide gives is for the endpoint to return both plainToken and encryptedToken in its response.